**A marketplace that is still configured but lists nothing**

In Claude Code, a plugin marketplace may remain in your configuration while displaying an empty plugin list, even as the plugins you installed from it earlier continue to load. Check your account state when you see this. Signing out produces it, and so does signing in to another claude.ai organization. It is the expected behavior for a marketplace added from claude.ai, the kind whose local name begins with `claudeai-`.